A bare `ant apply --yes` is how edits to the analyst agent get published in the assistant-ui × Claude Managed Agents quickstart (anthropics/claude-quickstarts). You change `agents/spreadsheet-analyst.md`, then run:

```
ant apply --yes
```

The edit becomes a new version of the agent, and the next session picks it up. The quickstart's CLAUDE.md tells Claude to offer extensions of this kind only after the base app works, to ask which ones (if any) the user wants, and to pull exact shapes from the `shared/managed-agents-*.md` docs of the `/claude-api` skill.